After revising a skill that already exists on Anthropic's API, a developer looks for an update method on `client.skills()` and sees only `create`, `retrieve`, `list` and `delete`. He also wants to see the skill's earlier revisions.

In the Anthropic Rust SDK (`anthropic-sdk-rust`), skill versions have a nested accessor, `client.skills().versions()`, with four methods:

- `create(VersionCreateParams)` calls `POST /v1/skills/{skill_id}/versions` and returns `SkillVersion`.
- `retrieve(VersionRetrieveParams)` calls `GET /v1/skills/{skill_id}/versions/{version}` and returns `SkillVersion`.
- `list(VersionListParams)` calls `GET /v1/skills/{skill_id}/versions` and returns `Page<SkillVersion>`.
- `delete(VersionDeleteParams)` calls `DELETE /v1/skills/{skill_id}/versions/{version}` and returns `DeletedSkillVersion`.

He adds his revision with `create` and reviews the others with `list`. The params names begin with `Version`, while the response types are named `SkillVersion` and `DeletedSkillVersion`.